**Q: My manager wants charts of token spend and cost across our Claude Agent SDK agents. Someone said I have to opt into a beta flag to get those. True?**

That isn't true. Charts like these come from OpenTelemetry metrics, and metrics do not need `CLAUDE_CODE_ENHANCED_TELEMETRY_BETA`, which is required for traces. With `CLAUDE_CODE_ENABLE_TELEMETRY=1` set, you enable metrics through `OTEL_METRICS_EXPORTER`:

```
CLAUDE_CODE_ENABLE_TELEMETRY=1
OTEL_METRICS_EXPORTER=otlp
OTEL_EXPORTER_OTLP_PROTOCOL=http/protobuf
OTEL_EXPORTER_OTLP_ENDPOINT=https://collector.example.com:4318
```

The metrics signal from the Claude Agent SDK contains counters for tokens, cost, sessions, lines of code, and tool decisions. The token and cost counters are the ones that your manager's charts need.